**Q: My MCP server works perfectly in Claude Desktop and Claude Code, so it must be fine. Why does it fail in Claude for Excel on our gateway deployment?**

Success in those clients doesn't show that the server suits the add-in, because Claude Desktop and Claude Code don't enforce CORS, the browser's cross-origin rules. In the Claude Office add-ins on a third-party platform, each request to a connector comes from the origin `https://pivot.claude.ai`, and the browser throws away any response that lacks CORS headers. Check whether your server sends those headers; a server without them can pass in Desktop and Code and still fail in the add-in.